**Deleting a skill version from the shell**

To remove one version of a skill from a terminal through the Claude API, set three shell variables: `SKILL_ID` for the skill, `VERSION` for the version, and `ANTHROPIC_API_KEY` for the key that goes in the `Authorization: Bearer` header. Then run:

```bash
curl https://api.anthropic.com/v1/skills/$SKILL_ID/versions/$VERSION \
    -X DELETE \
    -H 'anthropic-version: 2026-10-21' \
    -H "Authorization: Bearer $ANTHROPIC_API_KEY"
```

This curl command calls Delete Skill Version, which is listed in the beta API reference.